**Do session transcripts go away by themselves when a Claude Managed Agents agent uses workload authorization grants?**

They don't. Managed Agents sessions are stateful resources, and their transcripts persist until you delete them. Workload authorization grants (WAG), a request-only beta on the Claude API that lets an agent call an MCP server under its own identity, don't change that. As part of Claude Managed Agents, they aren't eligible for zero data retention (ZDR). There is one exception to that rule: self-hosted Managed Agents under Legacy ZDR. The fact that the grant itself is a short-lived token has no bearing on how long a transcript is kept.